A string of digits is the form that a Zoom meeting identifier should be normalized to in an Android app using the Meeting SDK. The meeting number passed to an attendee join is described as normalized, too. The rule is the second of three guardrails in the Android Join/Start Pattern, an example document in the partner-built Zoom plugin for Claude in anthropics/knowledge-work-plugins.